**Our Slack admin told me to "put the support team's tools in a Bundle" for Claude Tag. What goes into one?**

A Claude Tag Bundle groups access under one name. It can hold things such as connectors, repositories, plugins, credentials, and domains, and it can carry instructions for Claude, though those are optional. To put it to use, you attach it to a Slack channel or a Slack workspace, which lets Claude work with the team's tools in that place. For your case, a Bundle named Support tools might cover the issue tracker and the support runbooks repository, and you would attach it to the support channel. If you plan to script the attachment, the Claude Tag API is in beta and limited to Claude Enterprise organizations.